# Worked example: adding finance context to an existing data skill

Suppose an analyst already has a company data analysis skill and tells Claude, "Add context about finance." That phrasing matches an Iteration Mode trigger of data-context-extractor, a skill in the data plugin of Anthropic's anthropics/knowledge-work-plugins repository. Iteration Mode improves an existing skill by adding domain-specific reference files, and finance is among the new data domains that the skill lists as common gaps.

**The questions.** In the Targeted Discovery step, the skill has Claude ask three questions written around a [domain] slot. Filled in for this case, they become:

- "What tables are used for finance analysis?"
- "What are the key metrics for finance?"
- "Any special filters or gotchas for finance data?"

**Documenting a metric.** Suppose the analyst names ARR in answer to the second question. The skill's Reference File Standards ask for five fields in metrics documentation:

- **Metric Name**: a human-readable name.
- **Definition**: an explanation in plain English.
- **Formula**: the exact calculation, with column references. The skill's own illustration of an exact formula is ARR = monthly_revenue × 12.
- **Source Table(s)**: where the data comes from.
- **Caveats**: edge cases, exclusions and gotchas.

**Finishing.** Step 4, "Update and Repackage", closes Iteration Mode with four actions in order. Claude adds the new reference file, here `references/finance.md`. It then updates the section of SKILL.md called "Knowledge Base Navigation" so that finance appears there. After that it repackages the skill, and finally it presents the updated skill to the analyst.